**Which object carries `document_text_limit_exceeded`**

An application that sees the code `"document_text_limit_exceeded"` in error details from the Claude Messages API is looking at a `DocumentTextLimitExceededErrorDetails` object. The code is stored in the `error_code` field, the same field name that other error details objects use for their own values, such as `"image_dimensions_too_large"` in `ImageDimensionsTooLargeErrorDetails`.

```
error_code: "document_text_limit_exceeded"
```